Elena has a working custom tool that lists paid insurance claims page by page. She would like Claude to loop over it in code and hand back a total, without requesting each page itself.

On the Claude API this is programmatic tool calling, and it takes two changes to the `tools` list. Add the code execution tool, then mark the custom tool as callable from it with `allowed_callers`. In Python, where `LIST_CLAIMS` is her existing tool definition (a dict with `name`, `description` and `input_schema`):

```python
tools = [
    {"type": "code_execution_20260120", "name": "code_execution"},
    LIST_CLAIMS | {"allowed_callers": ["code_execution_20260120"]},
]
```

The value in `allowed_callers` is the code execution tool's type string. The model then writes one script that makes the calls from a code execution container and reads only what the script prints. Every call the script makes still goes out to Elena's code and back.